The Latch MCP, offered through the LatchBio listing in the Claude marketplace, links Latch with Claude. The listing names three things a user can do once the two are connected. A user can browse data, start bioinformatics workflows, and monitor workflow executions, meaning the runs of those workflows. All three activities are carried out from Claude.